**Questions a team asks before trying the TypeScript Claude Agent SDK**

**We want Claude Code's abilities inside our own program. Which Anthropic product fits?**
The Claude Agent SDK fits that need. It lets developers build AI agents programmatically, and those agents come with Claude Code's capabilities.

**Which Node.js version should our machines have?**
Plan for Node.js 18 or later. The TypeScript package, `@anthropic-ai/claude-agent-sdk`, lists Node.js 18+ as its version.

**Does Anthropic train models on the feedback it collects from the SDK?**
Anthropic has clear policies against using feedback for model training. This is one of several safeguards that it has put in place for data from the Claude Agent SDK.

**What other privacy safeguards apply?**
Sensitive information is subject to limited retention periods, and access to user session data is restricted.

**Where are the complete details on those safeguards?**
Anthropic's Commercial Terms of Service and its Privacy Policy contain them. The Commercial Terms of Service are at https://www.anthropic.com/legal/commercial-terms, and the Privacy Policy is at https://www.anthropic.com/legal/privacy.

**Is there a community of people building with the SDK?**
Yes. Developers working with the Claude Agent SDK gather on the Claude Developers Discord, which is reached through https://anthropic.com/discord. A team can ask for help there, share feedback, and talk about its projects with other developers.